For a market-research agent running in a sandbox, a developer drops the customer's token into a plain text file and wonders where the file should go and what it should contain.

With Linked billing, in the Claude Platform OAuth beta, the customer's OAuth access token goes in a JSON credentials file at `<config_dir>/credentials/<profile>.json`: a `credentials` directory under the configuration directory, with the file named after the profile. Its body has three fields, shown here in Python:

```python
body = {"type": "oauth_token", "access_token": token, "expires_at": expires_at}
```

`type` is the literal string `oauth_token`, `access_token` is the customer's token, and `expires_at` is the integer time at which the token expires. Timing matters as well: the token that you write must have more than 30 seconds left before its `expires_at`.